A freelance developer named Tomás likes to know, before adding a tool, what will run on his laptop and what will fire at set moments during his work. He is considering Swagger Contract Testing, the Claude marketplace plugin for PactFlow and Pact contract testing. Its list of included parts names a component called Smartbear, marked "Runs on your computer," so that piece operates on his own machine. The plugin also includes two hooks, which are steps tied to particular events. The PostToolUse hook runs after a tool call, and the SessionStart hook runs when a session starts. With that, Tomás has what he wanted: one local component, Smartbear, and two trigger points, after tool calls and at the start of a session.